Workload Identity Federation (WIF) between Microsoft Entra ID and the Claude API is set up in four steps, the same on every Azure platform:

1. Create one app registration in the Entra tenant to represent the Claude API token audience.
2. Set up the identity for the platform where the workload runs.
3. Configure Anthropic by registering the tenant's Entra issuer, creating a service account, and writing a federation rule that matches the token's claims.
4. Exchange the Entra-issued token for an Anthropic access token at runtime.